A "real check," in the verification instruction recommended for Claude Sonnet 5.5 coding system prompts, is one that exercises the changed code. The instruction names four kinds:

```text
When you change code that can be run, built, or type-checked, run a real check that exercises the change before reporting it done: the project's tests, type-checker, or build, or the changed command itself.
```

Two things fall outside the definition: a check that only looks at syntax, and a check command that failed to start. When none of the four can run, and only then, the model names the check it left unrun, gives the reason, and doesn't report the change as done.